`traces.endpoint_url`, the optional full traces URL on the Anthropic Terraform provider's `anthropic_beta_telemetry_destination` resource, treats `null` differently by operation. On create, `null` is the same as leaving the argument out. On update, `null` removes it, and the API then posts traces to the destination's `endpoint_url` with `/v1/traces` appended. A change of this URL alone keeps the destination's registered request headers.

```terraform
traces = { endpoint_url = null }
```